**Q: Can I stop the same JWT from being exchanged twice when using a federation issuer with the Claude API?**

Yes, for tokens that carry a `jti` claim. The `check_jti` boolean on a federation issuer (an external OIDC identity provider your organization trusts) decides whether the jwt-bearer exchange enforces JTI single-use, which is replay protection, for tokens from that issuer. The limitation is that it applies only to assertions containing `jti`. Tokens without that claim are still accepted, with no single-use enforcement. Set it through the beta Update Federation Issuer endpoint, using an OAuth access token with the `org:admin` scope in `$ORG_ADMIN_TOKEN`:

```bash
curl https://api.anthropic.com/v1/organizations/federation_issuers/$FEDERATION_ISSUER_ID \
    -H 'Content-Type: application/json' \
    -H 'anthropic-version: 2026-10-21' \
    -H "Authorization: Bearer $ORG_ADMIN_TOKEN" \
    -d '{"check_jti": true}'
```